`alias_httpx()`, a function of the `httpx2` package, is the process-wide alternative to editing imports when an application upgrades to `anthropic` Python SDK 1.x. After one call, `import httpx` yields `httpx2` and `import httpcore` yields `httpcore2`, so no other file needs changes. The other route is to edit imports so that each object passed to the SDK comes from `httpx2`, the maintained fork of `httpx`. The alias has two limits: it must execute before anything imports `httpx` or `httpcore`, and libraries must not use it.